The competitive-brief skill in Anthropic's product-management plugin includes a list of competitive movements to track over time. It covers product launches and feature releases, found in changelogs, blog posts and press releases; pricing and packaging changes; and funding rounds and acquisitions. It also covers key hires and job postings, which the skill says signal strategic direction, along with customer wins and losses (especially one's own wins and losses), analyst and review coverage, and partnership announcements.